The engineering lead at a small events company wants to know whether his team gets anything useful from Claude's Zoom help before anyone has set up access credentials, or whether all of it waits on that setup.

The Zoom Plugin for Claude, a partner-built plugin in Anthropic's knowledge-work-plugins repository, works in two modes. In standalone mode, Claude uses the Zoom skills and reference material bundled with the plugin. In supercharged mode, Claude can also use the bundled Zoom MCP servers, the Zoom-hosted servers defined in the plugin's `.mcp.json` file, for live tool access.

Supercharged mode adds to standalone mode instead of replacing it. His team can begin right away with the bundled skills and references. Later, once they export bearer tokens for the Zoom surfaces they want Claude to use, Claude can also call live Zoom tools.